A developer at a regional bus company has written a keyword router: messages mentioning rain go to a request with only a weather tool, and messages mentioning clocks go to one with only a time tool. Questions about both break it.

The Claude API makes the router unnecessary. The `tool_choice` parameter defaults to `auto`, and parallel tool use is on unless `disable_parallel_tool_use` is set. Together, these defaults let Claude call any of the tools specified in the request, or more than one of them in a single assistant turn. In the Anthropic Python SDK, where `weather_tool` and `time_tool` are tool definitions with a name, description and `input_schema`:

```python
from anthropic import Anthropic
client = Anthropic()

response = client.messages.create(
    model="claude-sonnet-5-5",
    messages=[{"role": "user", "content": "What's the weather and time in San Francisco?"}],
    max_tokens=1000,
    tool_choice={"type": "auto"},
    tools=[weather_tool, time_tool],
)
```

The response may then contain one tool call or several.